Marta is building a C++ desktop app for online cello lessons and wants faces to appear and vanish as students come and go. She asks where that logic should live.

The video-sdk/windows skill in the Zoom plugin (GitHub repository anthropics/knowledge-work-plugins) answers with an event-driven pattern for the Zoom Video SDK for Windows. It marks as critical that video subscription must be event-driven and manual. One class inherits the SDK's callback interface, `IZoomVideoSDKDelegate`:

```cpp
class MainFrame : public IZoomVideoSDKDelegate {
private:
    std::map<IZoomVideoSDKUser*, IZoomVideoSDKCanvas*> subscribedUsers_;
    HWND videoWindow_;
```

The class overrides five callbacks. `onSessionJoin` starts and subscribes to her own video, `onUserJoin` subscribes to new remote users, and `onUserVideoStatusChanged` re-subscribes when video turns on or off. `onUserLeave` unsubscribes a departing user, and `onSessionLeave` cleans up every subscription. Each subscription attaches a user's video canvas, the SDK object used to display that video, to a window.